An engineer's prototype for proofreading Japanese reports keeps proposing trivial rewordings that annoy the reviewers, and it ignores years of earlier human corrections. He is looking for a production design that handles both problems.

The document review system that Nomura Research Institute (NRI) built on Claude in Amazon Bedrock addresses each one, according to Anthropic's case study. It stores past review examples in a database and uses them as few-shot examples, which are sample cases placed in the prompt to show the model what is wanted. It also filters out common AI mistakes, such as suggesting non-substantive changes. The case study reports that the system matches human reviewer accuracy in identifying document issues. The model version that the case study names, for top performance in NRI's internal benchmarks, is Claude 3.5 Sonnet.